**How many companies fit in a detailed financial request to Claude**

Three to five companies is the general guideline for one detailed financial analysis request to Claude. Two related limits go with it: name the individual line items needed instead of pulling whole financial statements, and choose a date range sized to the question instead of the full available history. Large requests can slow the analysis and produce overwhelming output that is hard to interpret. These three habits make up the prompting principle of controlling data volume.